**Our CI compares consecutive Claude request bodies to predict preserved-thinking breaks. It started giving wrong answers on multi-model conversations. Why?**

The likely reason is that your models use different system prompts. Preserved thinking's prefix check asks whether the conversation before a replayed `thinking` block is unchanged, and a pairwise diff approximates that question. With per-model system prompts, the approximation fails in both directions: the diff can flag a pair of requests that the API accepts, and it can pass a pair that the API rejects.

Treat the diff's verdict on these conversations as a lead only. Confirm it by probing, meaning that you send the actual requests to the API and see whether a break is reported. A clean diff is not proof of safety here, and a flagged one is not proof of a bug.